**Claude Code TypeScript and Python SDKs (June 2025 release)**

The Claude Code TypeScript SDK and Python SDK were both released with Claude Code 1.0.23 on June 16, 2025. At that release, TypeScript developers got started by importing `@anthropic-ai/claude-code`, and Python developers installed the SDK with pip:

```
pip install claude-code-sdk
```

An earlier version, 1.0.22 (June 12, 2025), had already renamed the SDK field `total_cost` to `total_cost_usd`.